**Bio-Research plugin workflows: single-cell and sequencing**

Anthropic's Bio-Research plugin lists several common workflows, two of which concern data analysis. In Single-Cell Analysis, a researcher runs quality control (QC) on scRNA-seq data and then uses scvi-tools, the plugin's deep learning skill, for integration, batch correction and cell type annotation. In the Sequencing Pipeline workflow, a researcher downloads public data from GEO/SRA, runs nf-core pipelines for RNA-seq, variant calling or ATAC-seq, and verifies the outputs.